Hannah, a freelance developer working for a travel agency, is hand-assembling an HTTP request that fetches one line of agent work from Amazon Bedrock. The URL and the AWS signing are done. What remains is deciding which Anthropic-specific headers to attach and what values to give them.

Get Session Thread (Amazon Bedrock), which belongs to the Claude API's beta Managed Agents interface and retrieves one execution thread of a session, accepts two optional headers. `anthropic-version` is a string. `anthropic-beta` is an array of AnthropicBeta values. Anthropic's example request sends both, with `2026-10-21` as the version and `managed-agents-2026-04-01` as the beta value:

```bash
-H 'anthropic-version: 2026-10-21' \
-H 'anthropic-beta: managed-agents-2026-04-01'
```

Hannah copies those two lines into her request to `GET /anthropic/v1/sessions/{session_id}/threads/{thread_id}`, so that her headers match the example exactly.